Unattended runs of Claude Managed Agents (beta) can still hit tool calls that pause for approval, with no person present to review them. Allowing every paused call is never the way to keep such a run moving. When no one is watching, the application's approval function (for instance a developer-written `approve` in a Rust event-streaming loop) should deny the paused call.